A field technician is about to recover a pharmacist's missing assistant history on a Windows PC and wants a safety copy first. He plans to reuse the backup folder from a previous visit.

Backing up is the first step in restoring the earlier Claude for M365 store, and it needs a fresh folder:

1. Close every Office app, including Outlook.
2. Run the Claude for M365 data export script with an output folder outside the Office folder. Use a new one each time, because the script replaces an earlier export.
3. Before opening any Office app, copy every `https_pivot.claude.ai_0*` folder, with its contents, into the output folder. The script copies only older-format stores and can skip one that it doesn't recognize.
4. Use one new subfolder per `IndexedDB` folder, and note the path it came from.

He treats the output folder as a secret.